### Combining typed params with an undocumented field in one call

**Question:** Most of my request fits the Anthropic Go SDK's structs nicely, but one nested field doesn't exist in them. Can I see the whole thing written out? I can't tell where the extra bit is supposed to go.

**Answer:** Fill in the typed struct as usual, then pass `option.WithJSONSet()` as an argument after the params. The `Foo` types below are made up; substitute the real service and params types that you're calling.

```go
params := FooNewParams{
	ID: "id_xxxx",
	Data: FooNewParamsData{
		FirstName: anthropic.String("John"),
	},
}
client.Foo.New(context.Background(), params, option.WithJSONSet("data.last_name", "Doe"))
```

`ID` and `FirstName` come from typed fields. The path `"data.last_name"` uses sjson syntax, where the dot reaches into the body's `data` object to set the undocumented field.